An interior-design studio's developer got a room-description generator talking to the Claude API over a weekend by following Anthropic's example for Workload Identity Federation with Okta. Along the way he switched off one protection on the Okta app, and now he wants to copy those settings straight to the live system.

The setting was the application's Demonstrating Proof of Possession (DPoP) requirement. Following Anthropic's Okta example might require disabling it. The example, however, shows just one way to configure and authenticate to Okta, and the production setup should meet the organization's own security requirements, guidance and practices.

Before promoting the generator, he takes the whole Okta configuration, including the DPoP change and the client authentication method (`private_key_jwt` or a client secret), to whoever sets the studio's security practices and checks it against them.